**To keep config simple I'd like one shared skill list attached to every agent we create in Claude Managed Agents. We're far below the cap, so any reason not to?**

Yes: startup time. The more skills a session mounts, the longer its sandbox takes to start, so being under the limit of 500 skills per session doesn't make extras free. Each added skill also uses a modest part of the session's context window for its instructions and metadata.

Skills are attached through the `skills` array when an agent is created, so choose them per agent at that point. An agent that only builds spreadsheets gets `xlsx` and not `pptx`, `docx`, or `pdf`. In Claude Managed Agents (beta), attach just what each agent's task needs.